On the same afternoon, a deputy general counsel at a logistics firm decides one lawsuit is now more likely to go badly, and a regulator's subpoena arrives in another. He wants to know what else each event should make him revisit. The `/matter-update` skill in Anthropic's litigation-legal plugin (repository anthropics/claude-for-legal) points both toward `materiality`, the log field that marks a matter `reserved`, `disclosed`, `monitored` or `none`.

When severity or likelihood changes, the skill's prompt reads: "Risk moved. Materiality should track. Current: `[current]`. Reclassify?"

For a regulatory or enforcement development, it reads: "Regulator action (subpoena, CID, enforcement notice) usually triggers disclosure analysis. Current: `[current]`. Change?"

The skill tells Claude to ask in both cases and to wait for an explicit answer before moving on.